Mechanism of Action, within the drug version of Section 6.1 in the clinical-trial-protocol skill (Anthropic's anthropics/healthcare repository), moves from the molecule's target to the patient. It begins with the biological target (receptor, enzyme, pathway, cell type) and the drug-target interaction (agonist, antagonist, inhibitor). It proceeds through downstream cellular effects and tissue-level effects to clinical effects. It then explains why the mechanism is relevant to the disease's pathophysiology and cites supporting preclinical and clinical data.